# Annotated listing: three extra options, line by line

When a Claude API endpoint accepts something that the Anthropic PHP SDK has no named parameter for, three options in `RequestOptions::with()` carry it. They work on any endpoint.

```php
use Anthropic\RequestOptions;

$message = $client->messages->create(
    maxTokens: 1024,
    messages: [['role' => 'user', 'content' => 'Hello, Claude']],
    model: 'claude-opus-5-6',
    requestOptions: RequestOptions::with(
        extraQueryParams: ['my_query_parameter' => 'value'], // A
        extraBodyParams: ['my_body_parameter' => 'value'],   // B
        extraHeaders: ['my-header' => 'value'],              // C
    ),
);
```

**A. Query string.** Give each query parameter a single home. Pass it as a documented parameter or through `extraQueryParams`, not both.

**B. Body.** Spell keys the way the API does. The method argument above is `maxTokens`, but the matching extra key would be `max_tokens`. When an extra key matches a documented parameter, its value takes the place of the entire parameter, nested values included, with no merging.

**C. Headers.** An entry here replaces a header of the same name, even one the SDK sets by default. Some headers are exceptions. For example, when the client's token comes from a CLI sign-in or Workload Identity Federation, the SDK sets `Authorization` itself. Betas don't belong on this line either: use a beta method's `betas` parameter instead of writing an `anthropic-beta` header.

**What the listing can't do.** These options decorate a call to a method that exists. For an endpoint that is itself undocumented, the SDK offers `$client->request(...)`, which retains authentication, retries and the other client features.